A platform engineer maintains an internal editor where colleagues write permission rules for agents. She keeps a hand-typed list of tool names to catch typos, and it goes stale whenever a tool is renamed. She also restarts sessions each time a team wants another plugin folder.

Version 0.3.301 of the TypeScript Claude Agent SDK addressed both chores. It added two exports meant for checking permission rules and tool settings: `BUILTIN_TOOL_NAMES`, the public built-in tool names, and `LEGACY_TOOL_NAME_ALIASES`, the earlier names of those tools. Her validator can compare each rule against them, recognising a former name as well as a current one.

That release also added `addPlugins` to `Query.reloadPlugins()`. With it, a host application can load more plugin folders into a session that is already running, which removes her reason for restarting.